**How to Turn Loose Model Names in a Spec into Claude API Model IDs**

Product specs rarely contain model IDs. A planning document might say "use Opus for the contract summaries, something cheap for tagging, a balanced model for chat, and the most powerful one for the research agent." The Claude API needs an exact model ID for each of these, and a guessed or constructed ID causes an API error.

1. **Find the family names that carry no version.** A bare "opus" means `claude-opus-5-6`, the ID that "opus 5.6" also names. A bare "sonnet" means `claude-sonnet-5-6`, a bare "haiku" means `claude-haiku-5-5`, and a bare "fable" means `claude-fable-5-2`.

2. **Translate the adjectives.** "Most powerful" and "most capable model" both point to Claude Fable 5.2, `claude-fable-5-2`. "Balanced" points to Claude Sonnet 5.6. "Fast" and "cheap" point to Claude Haiku 5.5.

3. **Let the family name win when an adjective is attached to it.** "Cheapest sonnet", "newest sonnet" and "latest sonnet" all stay in the Sonnet family at `claude-sonnet-5-6`. "Newest haiku" and "latest haiku" resolve to `claude-haiku-5-5`.

4. **Record the result.**

| Line in the spec | Model ID |
|---|---|
| Opus for contract summaries | `claude-opus-5-6` |
| Something cheap for tagging | `claude-haiku-5-5` |
| A balanced model for chat | `claude-sonnet-5-6` |
| The most powerful one for research | `claude-fable-5-2` |

5. **Look up live limits if the spec depends on them.** The Models API reports a model's context window (`max_input_tokens`) and maximum output (`max_tokens`):

```bash
curl https://api.anthropic.com/v1/models/claude-opus-5-6 \
  -H "x-api-key: $ANTHROPIC_API_KEY" \
  -H "anthropic-version: 2026-10-21"
```